Four kinds of connection give "the richest experience", according to one plugin listing in the Claude marketplace: a support platform, CRM, knowledge base and project tracker. A team that has not connected these systems can supply context by hand and rely on the built-in frameworks instead. The plugin described this way is Customer Support, which turns Claude into a support co-pilot.